**Why did Claude Code offer to install a plugin out of nowhere?**

*I was in the middle of a Rust session, Claude edited a file, and a box titled "LSP plugin recommendation" popped up. I never asked for a plugin. What set that off?*

Claude Code noticed that a language server binary is already on your `PATH` while the code intelligence plugin that uses it isn't installed. For Rust, that would be the `rust-analyzer` binary without the `rust-analyzer-lsp` plugin. In that situation Claude Code offers to install the plugin for you through the **LSP plugin recommendation** dialog, which can appear after Claude edits a file.

A code intelligence plugin connects Claude Code to the language server, giving Claude diagnostics after edits and code navigation in terminal sessions.